On Monday morning, an engineer at a car wash chain inherits a host that a teammate updated on Sunday by running two sets of containers side by side. He needs to confirm that the switch finished.

A completed no-gap Docker Compose change to a Claude Enterprise MCP tunnel leaves three signs. The first Compose project has been removed. `.env` carries a `COMPOSE_PROJECT_NAME` line with the new project's name, generated as `mcp-tunnel-$(date +%s)`. And this command, run in the install's deployment directory, lists the new project's containers with no `-p` flag:

```bash
docker compose ps
```

All three result from the procedure's last step, which stops the old tunnel client, takes the old project down and writes the new name to `.env`. That step also unsets the `OLD` and `NEW` shell variables, so `.env` is where he reads the current name.